Claude Fable 5.1, acting as the lead agent in a coding agent, often waits for its subagents even when the harness permits it to continue. An immediately returning start tool makes carrying on possible without making it happen in every run. The lower average time to completion on coding tasks comes from the runs where the lead turns to other work while its subagents are busy.